A thesis supervisor receives a student's Word chapter that already holds earlier marked insertions and deletions. She wants further edits planned without losing sight of those marks. In the docx skill of the resume-generator demo (anthropics/claude-agent-sdk-demos), the tracked changes workflow begins by having Claude convert the document to markdown with tracked changes preserved:

```bash
pandoc --track-changes=all path-to-file.docx -o current.md
```

Pandoc is the conversion tool that the skill uses for text extraction, and the skill credits it with excellent support for preserving document structure. The `--track-changes` option takes `accept`, `reject` or `all`, and this first step uses `all`. The `-o current.md` part names the output file. With this markdown representation in hand, the workflow moves to its second step, in which Claude reviews the document and identifies all the changes needed.